Setting `defer_loading: true` on a tool keeps its definition out of context until the Claude API tool search tool discovers it. Two kinds of tools should go without the setting. One is the group of 3–5 tools that the application uses most often. The other is whichever tool holds the prompt caching breakpoint, `cache_control`. A definition cannot carry both properties: the API answers with a 400 error when `cache_control` sits on a deferred tool.